You may want Claude Code cloud sessions to stop using your GitHub credentials while your local GitHub CLI (`gh`) keeps working. One action does that: it deletes the credentials held for cloud sessions, whether you connected in the browser or with `/web-setup`, leaving them cut off from GitHub until you reconnect. The token itself is still valid on GitHub afterward. That action is disconnecting GitHub at claude.ai/customize/connectors.